**Should I send `/clear` before each one-shot `query()` in the Claude Agent SDK, just so nothing leaks in from earlier calls?**

There's no need. A fresh one-shot `query()` call already begins with empty context, so starting a new call gives you the clean start you're after.

The `/clear` command, which resets the conversation to an empty context, is useful in streaming input mode. In that mode you send multiple prompts over a single connection, and `/clear` lets the prompts that follow start with no prior conversation history. The conversation you cleared stays on disk, and passing its session ID to the `resume` option takes you back to it.